Seven values describe the state of a Datadog monitor: `Ignored`, `Unknown`, `Skipped`, `No Data`, `Warn`, `Alert` and `OK`. They appear in the `overall_state` field. Thirteen other values describe its kind, namely `composite`, `service check`, `metric alert`, `query alert`, `log alert`, `process alert`, `rum alert`, `slo alert`, `audit alert`, `event-v2 alert`, `trace-analytics alert`, `ci-pipelines alert` and `database-monitoring alert`. The datadog-api skill in Anthropic's claude-tag-plugins repository lists those for the monitor's `type` field.